# On-call runbook: thinking blocks rejected in a live Claude service

**Service:** a chat backend on `claude-sonnet-5-6`, a model with preserved thinking.
**Alert:** 400 errors containing "The block is bound to a different conversation", meaning that content before a thinking block changed after Claude produced it.

## Normal behavior

Every request carries `anthropic-beta: thinking-binding-controls-2026-08-01` and sets `thinking.block_binding.prefix_mismatch_behavior` to `"error"`, so a failed check is a 400 on every model. The handler logs the error, moves that one conversation to the setting below for all later requests, stores the choice alongside the conversation, and resends a single time.

```json
{
  "thinking": {
    "type": "adaptive",
    "block_binding": {
      "prefix_mismatch_behavior": "drop_block"
    }
  }
}
```

## When the resend fails too

| Response to the resend | Meaning |
|---|---|
| The same error again | The setting didn't reach the API. |
| It still says the setting requires the `thinking-binding-controls-2026-08-01` value in the `anthropic-beta` header | The header didn't reach the API. Check whether a proxy or library removed it. |
| It ends `block_binding: Extra inputs are not permitted` | The header didn't arrive, or thinking is off. |

## When a deployment leaves the setting unset

A service that omits `prefix_mismatch_behavior` is not following the log-and-handle pattern above. For that service, watch production traffic for failing thinking that reached Claude.

## Closing the ticket

A conversation need not stay on `"drop_block"`. Delete from its stored history the thinking blocks that the setting drops (the response's `input_transformations` array lists them), and leave in place the thinking Claude produced afterward. Provided nothing else has changed, the conversation passes with `"error"` again.